"How Anthropic teams use Claude Code" is an article that Anthropic published on July 24, 2025. It draws on interviews with employees across the company about their use of Claude Code, Anthropic's agentic coding tool, at work. Anthropic's conclusion was that agentic coding does more than speed up traditional development. In the article's words, it is "dissolving the boundary between technical and non-technical work, turning anyone who can describe a problem into someone who can build a solution."